**Error detection and navigation in .kt and .kts files**

For files ending in `.kt` or `.kts`, Claude can gain instant error detection, along with go-to-definition, find-references and type info, from a skill that works through kotlin-language-server. The phrase "kotlin lsp" is among the triggers listed for it. This skill is called `kotlin-lsp`, and it is the only item included in the Kotlin LSP plugin on the Claude marketplace.